**How to Ask Jentic for an API**

Jentic, a plugin in the Claude marketplace, answers plain-language questions about APIs. These steps follow the uses that its listing shows.

1. **Add the plugin.** The Jentic listing carries an "Add to Claude" link, which opens in a new tab.

2. **Describe the job when you have no candidate yet.** Jentic can find an API by use case, meaning by the task you need done. The listing gives this prompt as its example:

   > "I need to send transactional email at scale. Which APIs fit, and how do they price?"

   The prompt names no vendor. It states the need and asks about fit and pricing.

3. **Name the criteria when you want a side-by-side view.** Jentic can also compare options. The listing's example for this use is:

   > "Compare geocoding APIs on rate limits, auth, and free tier."

   Here the user supplies a category, geocoding, and three points of comparison.

4. **Read what comes back.** For a description of what you are building, Jentic returns the matching APIs together with their endpoints (the addresses you call), their auth (how you authenticate), and their rate limits (how many requests are allowed in a period).

Both example prompts are ordinary sentences, since Jentic takes its input as a plain-language account of the project.